Auto-compaction is how Claude Code manages context as a conversation approaches the auto-compact window. It condenses the conversation into a summary that retains the user's requests and key code snippets. Detailed instructions given early in the conversation may not survive the summary, so rules that must persist belong in CLAUDE.md, the markdown file of project instructions.